**Q: I've got a handful of pieces, some in Notion and one already live on our site. I'm assuming `/brand-review` can handle all that without me pasting everything in. Is that so?**

Yes. The `brand-review` skill in Anthropic's Marketing plugin (repository anthropics/knowledge-work-plugins) accepts content in four forms. You can paste it directly into the conversation. You can give a file path or a knowledge base reference, such as a Notion page or a shared doc. You can supply a URL to a published page. And you can submit multiple pieces for a batch review. Your Notion drafts fit the knowledge base form, the live page fits the URL form, and reviewing several pieces together is the batch case.